**The `cc-plugin-you-should-know` store file**

A file whose name starts with `cc-plugin-you-should-know`, under `~/.claude/plugins/store/`, holds data for Claude Code's "You should know" mod (v2.1.287 or later): your recent notes and the topics you marked as known. Claude Code deletes the file once no session has read or written it for the number of days in the `cleanupPeriodDays` setting. You can clear the notes and topics sooner by deleting it yourself while no session is running.